**Q: I'm new to equity research and keep seeing an "A" or an "E" after years. In Anthropic's earnings-analysis skill, am I right that A means actual and E means estimate?**

Yes. The best-practices reference of the earnings-analysis skill, in the earnings-reviewer plugin of the anthropics/financial-services repository, requires correct year notation, with "A" for actual and "E" for estimate. That item belongs to the factual-accuracy checks for an earnings update report. The same group of checks requires that the ticker symbol and the company name contain no typos, that dates be current and accurate, and that references to the quarter and year be correct.